An admin who wants a new credential to exist in exactly one Slack channel, with no period of wider exposure, can start from that channel's page. The sequence is **Claude's access**, then **Add**, then **Connector**, followed by picking the service under **Connect new** on the **Connectors** tab and clicking **Continue**; what goes into the connect form stays with that channel. Claude Tag also allows placing the credential in a bundle that names just this channel in its **Where it applies** list.